**Q: Just finished wiring up an eval for my Claude API app, and the full run costs real money. Is there a cheap sanity check to do first?**

Run two controls through the whole pipeline before the first full pass.

The first is an oracle, the known-good input: either the reference answers themselves or a variant that should score near 100%. The second is a null baseline, the known-bad input: empty output, a constant answer, or the majority class (always giving the most common label).

Send both through the same harness and grader that the real run will use. The oracle should pass and the null should fail. These two runs take minutes, and they catch most wiring bugs before those bugs cost you a full pass.